A translation agency messages its software vendor: "Your Claude features stopped working. We bought more credit two minutes ago and they still fail." Lena, the on-call developer, has to decide whether something is broken.

The vendor uses linked billing (beta), where the agency's linked Claude Console organization pays Anthropic directly. If nothing on a customer's account can pay for linked usage, its requests may be refused. A customer that is out of credits, for example, produces a 402 error. After the customer adds funds, the purchase can take some time to apply, so refusals just after a top-up don't necessarily signal a fault.

Lena can ask the agency to wait and to check its limits and billing in the Claude Console. Alternatively, she can resend the requests as platform-paid, without `billing_policy`, and tell the agency how long her company will cover them.